**My company pays for claude.ai Team, and we also have a Claude Console organization. Does either one get us programmatic Claude Code metrics?**

The Claude Console organization does. The Admin API isn't available to organizations on the claude.ai Team plan, and because the Claude Code Analytics API is part of the Admin API, the Team plan organization has no access to it either. A company with a Claude Console organization can use the Admin API through that organization, which opens up the Claude Code Analytics API and its daily usage metrics. Expect a limit on what comes back: the records cover only usage authenticated against your Claude Console organization.